To attach a user profile to a Claude API message request in Java, set the profile's id on `MessageCreateParams`:

```java
.userProfileId(id)
```

That id is the one returned by the Java SDK's user profile calls. A profile is made with `client.userProfiles().create(...)`, looked up with `client.userProfiles().retrieve(id)`, and enumerated with `client.userProfiles().list()`. User profiles are not a beta feature, so the matching `MessageCreateParams` is the one in `com.anthropic.models.messages`.